**Q: Our computer use agent works on a project across many sessions. We verify everything end to end after it implements a change, and we review the code. Is that enough?**

Add one more checkpoint. For agents built on Claude's computer use tool whose work spans multiple sessions, end-to-end verification should also run at the start of each session. Running it only after implementation leaves a gap.

What the opening check buys you is regression detection. Checks performed in a browser catch regressions left by earlier sessions, and code-level review alone misses those. In practice, have each new session begin with the end-to-end, browser-based check, and keep your post-implementation verification as well. Anthropic's engineering article "Effective harnesses for long-running agents" has the details.